An agent that has been reading from the Claude prompt cache all morning suddenly logs `usage.cache_read_input_tokens` as zero. The number confirms that nothing was read from the cache, yet it says nothing about which part of the request is responsible. Finding the culprit takes a comparison of the new request with the one before it, and the Claude API can run that comparison for you and name the place where the two part ways. The feature that does this is cache diagnostics, which a request opts in to by including a `diagnostics` object.